**Finding out which server asked and what the user submitted**

A hook script that needs to know which MCP server requested input, how the user responded, and which values were entered can read all three from the input of Claude Code's `ElicitationResult` event. The server appears in `mcp_server_name`, the response in `action`, and the values in `content`. Because `content`, `mode` and `elicitation_id` are optional, they may be absent. Common fields like `session_id` and `cwd` arrive as well. An accepted form includes:

```json
"action": "accept",
"content": { "username": "alice" },
"mode": "form"
```